**Cross-session messaging with containers and WSL 2**

Cross-session messaging lets one Claude Code session send text to another, but two boundaries on a single computer block it. A session inside a container can't reach a session on the host, and the host session can't reach the container session. The same holds between a session inside WSL 2 and a native Windows session. Two sessions that share one container are able to message each other, and that includes containers on a self-hosted runner.